**Reference card: three endpoints and the data terms behind them**

Async tools (beta) let an agent in Claude Managed Agents go on working and answering messages while its tool calls run. The data handling terms for the feature name these endpoints as applicable:

```text
/v1/agents
/v1/sessions
/v1/environments
```

Two statuses apply to them.

| Item | Status | Exception or scope |
| --- | --- | --- |
| Zero data retention (ZDR) | Not eligible | Self-hosted Managed Agents under Legacy ZDR is the exception |
| HIPAA | Not eligible | Covers all Managed Agents sub-features |

**Reading the ZDR row.** The default answer is no: ZDR does not extend to async tools. Exactly one case differs, and its description has two parts, self-hosted Managed Agents and Legacy ZDR. Quote both parts when you describe the exception, because "self-hosted" alone does not state it fully.

**Reading the HIPAA row.** The ineligibility belongs to Claude Managed Agents as a whole. Async tools are one of its sub-features and carry the same status. The Legacy ZDR exception is part of the ZDR row only, and no exception is listed for HIPAA.

**What a session keeps.** Sessions are stateful resources. A transcript persists until you delete it, whether or not the session was created with async tools turned on. An application that wants a finished session's transcript gone has to delete it.

**Remembering the scope.** Async tools are switched on when a session is created, so `/v1/sessions` is the endpoint that comes to mind first. The terms also list `/v1/agents` and `/v1/environments`.